While building a theme picker for a Model Context Protocol (MCP) server, a front-end designer writes each option with a numeric id, a `label` and an `icon`. A colleague checks it against the meta-schema proposed by MCP SEP-1330 (created 2025-08-11), and the options do not match.

In both titled definitions of that meta-schema, `TitledSingleSelectEnumSchema` and `TitledMultiSelectEnumSchema`, each `anyOf` entry is an object with exactly two required properties. `const` is a string holding the enum value, and `title` is a string holding its display name. No additional properties are permitted.

```json
"anyOf": [
  { "const": "#FF0000", "title": "Red" },
  { "const": "#0000FF", "title": "Blue" }
]
```

To fit, she puts the value in `const` as a string, renames `label` to `title` and removes `icon`. SEP-1330 has Final status and omits later protocol changes, so the current MCP specification remains the authority for what she ships.